A preliminary end-to-end run precedes any in-depth audit of a Claude API eval. It means executing the eval once, start to finish, on a handful of cases. Finding a recent results file is an acceptable alternative. The step exists because a surprising number of discussions about eval quality turn out to concern code that does not currently run.